**I'm a product manager and new to connectors. A colleague said I should try the Mixpanel one for Claude, but what kinds of work does it actually cover?**

The Mixpanel connector's listing in the Claude marketplace names five areas of work. First, you can run analyses, specifically segmentation, funnel and retention analyses. Second, you can explore your event taxonomy. Third, you can manage metadata in Mixpanel's Lexicon. Fourth, you can analyze session replays. Fifth, you can resolve data quality issues. All of this happens directly in Claude, so the connector spans both the analysis of product data and the upkeep of its metadata and quality.